**A "Set by" label on the Default row of the model picker**

Running `/model` with no argument opens the Claude Code model picker. If its Default row reads "Set by ANTHROPIC_DEFAULT_MODEL", the Default option currently resolves to the model named in that environment variable. An organization default model, where one applies, takes the variable's place in resolving Default. The variable behind the label, `ANTHROPIC_DEFAULT_MODEL`, needs v2.1.236 or later.